# Claude Code mods in the claude-code-playground repository

Anthropic's GitHub repository `anthropics/claude-code-playground` collects ways that people on the team configure Claude Code. One kind of setup that it holds is the mod.

## Definition

A mod is a Claude Code plugin that carries a hooks module. A mod can do two things: it can change what Claude Code does, and it can draw user interface of its own. A pane with buttons is one example of that interface, and a line above the prompt is another.

## How the folder is organized

The mods live in `claude-code/mods/`, where each mod has a folder to itself. A folder is a complete plugin. It also includes a README that explains how the mod was built, and these READMEs are based on the repository's shared template, `_template/README.md`.

Three mod folders are present:

- `blast-radius/`
- `replay-theater/`
- `token-weather/`

## Status of the mods

The repository describes the entries in its `claude-code/` directory as "personal setups shared as-is, not recommendations." That description covers the three mods, just as it covers the hook examples, `CLAUDE.md` files, `settings.json` examples and workflows in the neighboring folders.

## Version requirement

The mods require Claude Code 2.1.287 or a later release. From that version onward, Claude Code loads mods by default.